**I've finished setting up litigation-legal. What are my options if I want to change the profile or use it again?**

The cold-start-interview skill of the litigation-legal plugin (in Anthropic's claude-for-legal repository) lists four routes for the practice profile, the file holding your setup answers. For a quick change, edit the file directly. The other three are commands:

```
/litigation-legal:cold-start-interview --redo
/litigation-legal:cold-start-interview --new-matter
/litigation-legal:cold-start-interview --check-integrations
```

`--redo` runs a full re-interview. `--new-matter` reuses the practice profile on a new matter, and it is offered for firm-associate and solo users. `--check-integrations` re-checks what is connected. The file to edit by hand is `~/.claude/plugins/config/claude-for-legal/litigation-legal/CLAUDE.md`.